**A program that I started through Git Bash in a Claude Desktop session closed when the app updated on Windows. Bug?**

It is expected if your third-party deployment uses an MSIX install of Claude Desktop on Windows. Version v2.31226.1 (2026-10-09) changed those installs so that programs started through Git Bash in a session ended when the app updated. Before that release, such programs stayed open.

If you still need the program after an update, start it again. This was the only user-facing change listed for v2.31226.1, which bundled Claude Code 2.1.295; the General, Code and Cowork areas had none.